**Q: Building a tutoring app on the Claude API with "teach" and "quiz" phases. My plan was one tool list per phase. Any downside?**

Each swap would discard the whole prompt cache. Tools render at position 0 of the prompt and caching is a prefix match, so adding, removing, or reordering a tool invalidates everything that follows, including the conversation so far.

Send one fixed tool set for both phases and signal the phase another way. One option is to give Claude a tool that records the mode transition. The other is to pass the mode as message content after the existing history:

```json
{"role": "system", "content": "Quiz mode is active."}
```

Use that `role: "system"` form only on models and platforms that support mid-conversation system messages (Claude Sonnet 5 does not). Otherwise state the mode as text in a user message.